**`claude_enterprise_upgrade_credit_updated`**

The Compliance API activity `claude_enterprise_upgrade_credit_updated`, listed by `GET /v1/compliance/activities`, records that an organization admin cancelled, or turned back on, the monthly usage credit the organization receives for upgrading from the Team plan to the Enterprise plan, together with the recurring monthly charge that accompanies it. Its `action` field is `cancelled`, `resumed` or `unspecified`.

```json
{
  "type": "claude_enterprise_upgrade_credit_updated",
  "action": "resumed"
}
```